**Decision record: the sandbox for our dataset-cleaning agent**

**Status:** accepted

**Question.** Our PHP service and a Java batch job both start Claude Managed Agents sessions on Amazon Bedrock (beta). Each session needs a sandbox, the place where the agent's built-in tools run. Which one do we name?

**Options.** The sandbox is chosen per session with an Amazon Resource Name (ARN).

- *Amazon Bedrock AgentCore Runtime.* We pass the runtime's ARN, or the ARN of one of its endpoints, and the tools run in our AWS account.
- *Self-hosted.* We pass our Amazon Bedrock project's self-hosted environment ARN, and the tools run on our own machine.

**Deciding factor.** The datasets are in Amazon S3, and we plan to keep our cleaning skills there too. A session can name S3 files and folders, and skills can be stored in S3, only with AgentCore Runtime. On a self-hosted sandbox, both would have to be in the sandbox itself. Either way we write the skills ourselves, as Amazon Bedrock has no prebuilt ones.

**Decision.** Use AgentCore Runtime.

**Implementation note.** The session field is `environment_id`. The PHP service writes it as `environmentID` and the Java job as `environmentId`. A future C# or Go client would write `EnvironmentID`.

**Accepted risk.** When a tool call waits for approval, the session waits without a time limit. On AgentCore Runtime, that wait can last longer than the session's container, and the files in the container go with it. Partly cleaned data could be lost if an approval sits unanswered for a long time, so approvals are assigned to someone on duty.